**Staircase walk: searching Claude model and effort together**

A staircase walk is a search method that treats Claude model tier and effort setting as one surface. It addresses the weaknesses of two alternatives. Fixing the model at default effort and then tuning effort never reveals the configuration where a stronger model at lower effort is cheapest. A full factorial grid, which tests every model and effort pair, does find that configuration, but only by paying for all the cells, most of which lie in the expensive corner.